**`"cache_control": {"type": "ephemeral"}` and search results**

The `cache_control` field applies prompt caching to a `search_result` block, the Claude API block that supplies citable text with a source and title. It is written on the block itself, at the same level as `citations`. A cached result can be reused across requests, which lowers cost and latency when the content is sent repeatedly. The usual prompt caching requirements, including minimum cacheable lengths, still hold.

```json
{
  "type": "search_result",
  "source": "https://docs.company.com/handbook",
  "title": "Employee Handbook",
  "content": [{ "type": "text", "text": "..." }],
  "citations": { "enabled": true },
  "cache_control": { "type": "ephemeral" }
}
```